Issuer URLs come in different formats, with or without a path component, and authorization server metadata may follow either OAuth 2.0 Authorization Server Metadata or OpenID Connect Discovery 1.0. A Model Context Protocol (MCP) client needs to work with both standards and with each URL format. For that reason, a client built around a single well-known endpoint falls short of version 2026-07-28 of the MCP specification, which makes attempting multiple well-known endpoints a MUST in authorization server metadata discovery.